**Q: Our team argues endlessly about agent design, like whether a sub-agent is worth the wait. How does Anthropic's data team settle those debates?**

By ablation: the team holds its offline eval set fixed, varies exactly one component and compares pass rates. Per its June 3, 2026 article, every structural decision about Anthropic's analytics skill is made this way, including which sources to expose, whether a sub-agent earns its latency and whether to merge two skills into one. A run takes an hour and, in the team's words, "replaces a lot of arguments." The practice extends to individual PRs. Each meaningful skill edit gets a before/after run on the relevant eval slice, with the delta in the PR description, which catches well-intentioned additions that make things worse.